**Saved our org instructions. How do I check Claude is following them?**

Start a new conversation and see whether Claude's replies match what you wrote. Then ask several different types of questions, so you can confirm that the instructions hold across a range of topics and not just the first one you tried.

Organization instructions are the custom instructions that Owners and Primary Owners on Claude Team and Enterprise plans set for everyone in the organization. Two details affect your test. Changes may take up to an hour to take effect across Claude products, so an immediate check can be misleading. Also, the instructions apply in chat, Claude Cowork, and Claude Code, but not in Claude for Excel, PowerPoint, Word, or Outlook.